Before a quarterly review, an operations lead at a freight company asks her engineer three things about their report-writing agent: what is it asked to deliver, how is the result judged, and how many tries does it get?

All three answers sit in one place in the Anthropic Terraform provider (public beta). The `anthropic_beta_deployment` data source reads a deployment, a configured instance of an agent, and its `initial_events` list holds the events sent to each session immediately after creation. Within it, `user_define_outcome` has three read-only attributes. The `description` string says what the agent should produce and is the task specification. The `rubric` attribute says how to grade the outcome. The `max_iterations` number is the count of eval→revision cycles before giving up.

```hcl
data "anthropic_beta_deployment" "reports" {
  deployment_id = var.deployment_id
}

output "outcomes" {
  value = data.anthropic_beta_deployment.reports.initial_events[*].user_define_outcome
}
```